**Q: With thinking on, how should I pull the reasoning and the answer out of a Claude response in Python? The content seems to hold different kinds of objects.**

It does. In the Anthropic Python SDK, `response.content` is a list of blocks, so loop over it and branch on `block.type`. A `thinking` block has `block.thinking` and `block.signature`. A `redacted_thinking` block has `block.data`. A `text` block has `block.text`.

```python
for block in response.content:
    if block.type == "thinking":
        print(block.thinking)
        print(block.signature)
    elif block.type == "redacted_thinking":
        print(len(block.data))
    elif block.type == "text":
        print(block.text)
```

On Claude Sonnet 5.5, `block.thinking` is empty by default; pass `thinking={"type": "adaptive", "display": "summarized"}` in the request to get a summary of the reasoning there.